**Skills related to `zoom-mcp`**

The `zoom-mcp` skill in the partner-built Zoom plugin for Claude lists four related skills. `zoom-rest-api` covers deterministic REST API access, including meeting CRUD (create, read, update, delete), which belongs in REST and is handed off from MCP. `zoom-oauth` covers OAuth implementation patterns. `zoom-webhooks` handles event-driven recording and meeting workflows. `zoom-rtms` deals with live media and transcript streams during active meetings.